Luis maintains a catalogue of company filings for a university library. For each PDF he records what it is, which period it covers and when it was released, but some excerpts carry no release date.

A model call that reads the pages as images can draft these entries, as shown in the Claude Cookbook recipe "Using Haiku as a sub-agent", written in Python for the Claude API. In its sample output, the Claude Haiku 5.5 sub-agent handling Apple's Q3 FY2023 PDF opened with a Document Identification section. It gave the document type as Condensed Consolidated Statements (10-Q excerpt), the fiscal quarter as Q3 FY2023, the period-end date as July 1, 2023, and the scope as unaudited quarterly statements with nine-month year-to-date comparisons. For the filing or release date it supplied none and wrote "Not explicitly stated in the provided document excerpt". Luis would look up that field elsewhere.